**Q: With Apple Events allowed in srt, I believe macOS still asks for consent before a sandboxed command scripts a running app, but not before it launches one with `open`. True?**

True on both counts. When `allowAppleEvents` is enabled in Anthropic Sandbox Runtime (srt) on macOS, scripting an already-running application via Apple Events is additionally gated by macOS TCC automation consent. Launching an application via `open` has no such gate.

TCC consent therefore does not contain the main risk of the option. A sandboxed command can still launch arbitrary applications with no user prompt, and those applications run outside the sandbox entirely, which removes code-execution isolation.